Kwame, a mobile developer, notices that his large code review in the Claude Desktop app's Code tab has stopped moving. The status reads `Paused at usage limit`, and he is about to quit the app and come back tomorrow.

His review is a Claude Code dynamic workflow, a script that directs many subagents, and it is waiting for his claude.ai usage limit to reset. Pausing in the Code tab needs v2.1.319 or later. Kwame should leave the app open, because the run needs that to continue after the reset.

To see how long a wait will last, Claude Code gives two places to look. While a run waits, both its progress line in the task panel below the input box and the header of the `/workflows` view show when the limit resets.